**Q: I'm filling in `portfolio.yaml` for claude-for-legal's IP Counsel plugin. My reading is that `use_in_commerce` only matters for trademarks. Right? And what goes in `classes`?**

Your reading is correct. In the register of the `/ip-legal:portfolio` skill, `use_in_commerce` applies to trademarks only, and it drives the analysis of the §8 Declaration of Use, a US trademark maintenance filing.

The `classes` field depends on the asset: Nice classes for a trademark, CPC/IPC classes for a patent, and null for anything else. A third field to check is `agent_managed`, which is set to true when a foreign associate or outside counsel manages the asset. The template's US trademark entry shows all three:

```yaml
classes: ["9", "42"]
use_in_commerce: true
agent_managed: false
```